**A one-item allowlist for signature algorithms**

Your list of accepted signing algorithms for Sign in with Claude (beta) should have exactly one entry, however many the discovery document names. An app that was switched to RS256 allows RS256, and every other app allows ES256. The algorithm is half of what a JWT library needs to check that Anthropic signed an ID token. The other half is Anthropic's public keys, and the discovery document gives their address as `jwks_uri`.